**When Claude pauses and when it proceeds: Claude Code 2.1.345**

Claude Code 2.1.345, dated December 10, 2026, adjusted three points at which Claude either stops for the user or moves ahead on its own judgment.

The first was plan mode. From that release, Claude itself decided whether a task called for the Explore and Plan agents. It also suggested plan mode only when the right approach was unclear, so a request with an obvious path was no longer a reason to propose it.

The second concerned questions. A single reply from Claude can contain a question for the user along with other actions Claude intends to take. After the change, asking the question stopped the rest: the other actions planned in that same reply did not run, and Claude decided again once it had the answer. Suppose Claude asks which of two config files is the live one and, in the same reply, had planned an edit to the first file. Under 2.1.345 the edit was dropped, and Claude chose its next step with the user's answer in hand.

The third applied only to computer use on macOS, where the user allows Claude to use particular apps. Version 2.1.345 restored an earlier behavior: when the user typed a new prompt, Claude could again use the apps that had been allowed in the last 24 hours. Two conditions were attached, the new prompt and the 24-hour window.

To see whether an installation is on this version or a later one, run:

```
claude --version
```